AWS CLI 2.42.0 or later can request access to zero data retention (ZDR) for end customers, your company's customers, on Amazon Bedrock. The role you use needs the `sts:GetWebIdentityToken` and `sts:TagGetWebIdentityToken` permissions. First turn on outbound identity federation, so AWS can confirm to Anthropic that the account is yours:

```bash
aws iam enable-outbound-web-identity-federation
```

A `FeatureEnabled` error here only means federation is already on. Then submit the request:

```bash
aws bedrock start-trusted-access-program-account-application \
  --program-identifier anthropic-zdr-platform \
  --region us-east-1
```